**Does rewording a field description throw away the grammar cache?**

*I've been avoiding edits to my schema's descriptions on Claude Opus 5.5, since I assumed any change to the schema forces a recompile.*

That assumption is too broad. On Claude Opus 5.5, as on Claude Mythos Preview and every model numbered 5.5 or lower, the Claude API compiles a structured outputs schema into a grammar and caches it. Edits limited to `description` fields leave that cache valid. A change to the structure of the JSON schema is what invalidates it, and the changed schema then has extra latency on its first request while the grammar compiles. You can revise description wording without losing the cached grammar, as long as the structure stays the same.